In the practice profile of Anthropic's commercial-legal plugin, the `**Active side:**` marker under `## Playbook` reads `sales`, `purchasing` or `both`, depending on which sides are filled in. It gets updated after a single-side interview, which covers playbook questions only and saves them under `### Purchasing-side playbook` or `### Sales-side playbook`. Such a run leaves out the escalation matrix, team details, integrations, role and practice setting, since those do not vary by side. It is started with the `--side` flag of the cold-start-interview skill from anthropics/claude-for-legal:

```
/commercial-legal:cold-start-interview --side sales
```